**Q: What counts as proof that our scheduled Security posture pull from the Compliance API actually works? A 200 response feels too weak for sign-off.**

The proof is a real activity reaching your storage. Once someone has attested to a security control (recorded a statement about one recommended setting or practice), run your Activity Feed read loop repeatedly until it stores the resulting `org_security_control_attestation_updated` activity. The loop is the job that pages through `GET /v1/compliance/activities` and saves each activity whose `id` it hasn't stored yet.

It may take several runs, because these activities can become queryable later than the feed's usual 1-minute indexing lag. A successful call shows little by itself: an empty `data` array is valid until an attestation is made or changed. Finish with one more run, which must not store the activity twice.